**Decision guide: which Claude API key should an application depend on?**

Many organizations on Claude Platform split environments into workspaces, the units that separate API usage inside one organization. Development is for testing and experimentation with lower rate limits, Staging is for pre-production testing with production-like limits, and Production carries live traffic with full rate limits and monitoring. The key types behave differently when people come and go, which matters most in Production.

**Must the traffic survive its author's departure?** A service account key fits. It goes on working after the user who created it has been removed. What it depends on is the service account: remove that account from the workspace and the key stops working there shortly afterward.

**Is one person experimenting in Development?** A personal key follows its user. Shortly after the user is removed from a workspace, the key stops working in it. If the user is removed from the whole organization, the key is archived, and re-inviting the user does not bring it back. New keys must be created.

**Did you inherit a workspace key?** These are legacy keys that have no owner. Removing a user from the workspace does not affect them, so removing a member will not cut off a workspace key that the member had been using.

**Is the key from Claude Code?** Claude Code mints a per-user key in the organization's Claude Code workspace at sign-in. Each such key is bound to the member who created it and stops working once that member is removed.

API keys work differently on Claude Models on Google Cloud (Anthropic managed) and Claude Platform on AWS, so check access on those platforms separately.